Wiz, a cloud security company, writes its entire codebase in Go, a programming language known for its memory safety and security properties. Anthropic's customer story about Wiz says that for one critical task, parsing PDF files, no adequate Go library existed. The story attributes the difficulty to the format itself: the PDF specification is decades old, and hundreds of different implementations exist across applications and devices, which makes comprehensive parsing extremely complex.